**Does the audience change when moving from STS to EKS projected tokens?**

Switching a Claude API workload from AWS STS tokens to EKS projected tokens changes where the audience is set, while the value stays the same. With STS, the caller passes the audience when it invokes `GetWebIdentityToken`. With EKS, the `audience` field of the `serviceAccountToken` projection in the Pod spec determines the `aud` claim of the token on disk. For Workload Identity Federation, which exchanges that token for Claude API access, the value in both places is `https://api.anthropic.com`.